For a weekend prototype, a student wants Claude to answer questions about a company's financial document. She has no search system and would rather not build one yet.

The straightforward option is to extract all the text from the document and place it in a single prompt, wrapped in tags, along with an instruction and the question:

```
Answer the user's question about the financial document.

<financial_document>
...the full extracted text of the report...
</financial_document>
```

This is the simple alternative to Retrieval Augmented Generation (RAG), which splits a document into chunks and sends only the relevant ones. Including everything sometimes works fine. It has limitations, though: very long documents won't fit within the hard token limits, Claude becomes less effective with extremely long prompts, and larger prompts cost more and take longer to process.